# Troubleshooting: Reading an MCP Tool Result

This entry covers questions that arise when inspecting the result of `tools/call`, the Model Context Protocol (MCP) operation that executes a tool, in protocol version 2026-07-28. The `result` object under discussion comes from a `searchFlights` tool:

```json
{
  "resultType": "complete",
  "content": [
    {
      "type": "text",
      "text": "{\"flights\":[{\"flightNumber\":\"EX101\",\"priceUsd\":640}]}"
    }
  ],
  "structuredContent": {
    "flights": [{ "flightNumber": "EX101", "priceUsd": 640 }]
  },
  "_meta": {
    "io.modelcontextprotocol/serverInfo": { "name": "travel-server", "version": "1.0.0" }
  }
}
```

**Symptom: the data seems duplicated.** This is intended. The text item in `content` is the JSON in serialized form, and it is there for backwards compatibility. `structuredContent` holds the same flights as a JSON object.

**Symptom: the flight data is an escaped string.** The code is reading `content`. The object form, the one that matches the tool's `outputSchema`, is in `structuredContent`.

**Symptom: the expected shape is unknown.** Call `tools/list` and find the tool's definition. The `searchFlights` definition has a `name`, a `title` ("Search Flights"), a `description` ("Search for available flights"), an `inputSchema` for its arguments and an `outputSchema` for what it returns. The item shape inside its `flights` array is declared like this:

```json
{
  "type": "object",
  "properties": {
    "flightNumber": { "type": "string" },
    "priceUsd": { "type": "number" }
  },
  "required": ["flightNumber", "priceUsd"]
}
```

A `priceUsd` given as a string in `structuredContent` would not conform to that schema.

**Symptom: it is unclear which server answered.** In the result above, the identity is not a top-level field. It is in `_meta`, a sibling of `resultType`, `content` and `structuredContent`, under the key `io.modelcontextprotocol/serverInfo`. The server is `travel-server`, version `1.0.0`.